# Glossary: reading a Claude spec table, with Claude Sonnet 5.6 as the example

**Adaptive thinking.** This is a mode in which the model itself decides how much to think, steered by effort. Claude Sonnet 5.6, Claude Opus 5.6, and Claude Fable 5.2 are listed as "Adaptive (always on)". Claude Haiku 5.5 is listed as "Adaptive", with no "always on" qualifier.

**Extended thinking.** This term means the manual `budget_tokens` mode. It belongs to earlier models and is not how thinking is controlled on Claude Sonnet 5.6.

**Effort.** The effort parameter sets the depth of thinking on Claude Sonnet 5.6.

**Default effort.** This is the effort parameter's default on the Claude API. Claude Fable 5.2 starts at `high`. Claude Sonnet 5.6, Claude Opus 5.6, and Claude Haiku 5.5 start at `medium`.

**Comparative latency.** The label ranks a model against the current lineup and is not a measurement in seconds. Claude Haiku 5.5 is rated Fastest, Claude Sonnet 5.6 is rated Fast, and Claude Opus 5.6 and Claude Fable 5.2 share the rating Moderate. The latency of a real request depends on how long the prompt is, how long the output is, and how much thinking effort is used.

**Reliable knowledge cutoff.** This date marks the point through which a model's knowledge is most extensive and reliable. For Claude Sonnet 5.6 it is October 2026.

**Training data cutoff.** This is a separate line in the specifications. On Claude Sonnet 5.6 it matches the reliable knowledge cutoff, so both read October 2026.